A fall from $183 USD to $63 USD and then to $28 USD per solved task went along with a solve rate rising from 7% to 15% to 41%. Failed attempts are billed too, so a higher pass rate determines the saving when the older model mostly fails. The opposite case, an older model that solves most tasks, leaves the cost per attempt as the deciding factor. Those numbers are Anthropic's Terminal-Bench 3 results at `high` effort for Claude Opus 4.7, Claude Opus 4.8 and Claude Opus 5, in that order.